**Who acts next, you or the schedule? A decision guide for failed triggers**

When a scheduled deployment in Claude Managed Agents (beta, `managed-agents-2026-04-01`) fails to create a session, it writes a failed run record. The record's `error.type` decides whether the deployment keeps firing and how much work falls to you.

**The schedule acts.** With `session_rate_limited_error`, the deployment makes its next attempt at the next occurrence. There is nothing to unpause.

**The schedule keeps firing, but you may need to change a setting.** A run that can't have async tools, the session feature set by the `async_tools` field, fails with `session_creation_rejected_error`. The deployment does not pause. If these failures continue, update the deployment with:

```json
{"async_tools": {"type": "disabled"}}
```

**You act, and the schedule waits for you.** These errors pause the deployment:

- `environment_archived_error`: the environment is archived.
- `vault_archived_error`: a referenced vault is archived.
- `vault_not_found_error`: a referenced vault can't be found.
- `agent_archived_error`: a subagent is archived.

For the environment and vault errors, choose between repairing the resource and updating the deployment to use a different one. Either choice must be followed by an unpause, shown here in the Python SDK:

```python
client.beta.deployments.unpause(deployment_id)
```

For the subagent error, remove or replace the subagent in the agent, update the deployment with the same agent ID in `agent`, and unpause after that.